**Small Postgres instance here. Can I shrink the self-hosted Claude Managed Agents pool to two connections?**

Two is below the floor. `store.pool_max_conns` (`CMA_STORE__POOL_MAX_CONNS`) sets the most database connections that one server's pool opens, and its minimum is `4`. If you leave it alone, the value is `24`.

```yaml
store:
  backend: postgres
  pool_max_conns: 4
```

The number describes a single server's pool, so account for every server you run when sizing the database. It applies only with `store.backend: postgres`. Write it as plain digits, without a sign, a leading zero, or an underscore.